A freight broker's Ruby service accepts a departure point in two forms: a short code like "JFK", or a fuller record with code and name. The engineer exposing it to Claude was about to add two separate fields and check which one was filled in.

`Anthropic::UnionOf[Type1, Type2]` in the Anthropic Ruby SDK lets a single field of an `Anthropic::BaseModel` schema take multiple possible types. With `Anthropic::UnionOf[String, Airport]`, the field accepts either "JFK" or an Airport object. The same helper builds an arbitrary nilable type, meaning one that also accepts `nil`: add `NilClass` to the union, as in `Anthropic::UnionOf[String, NilClass]`.

```ruby
class Airport < Anthropic::BaseModel
  required :code, String
  required :name, String
end

class Shipment < Anthropic::BaseModel
  required :origin, Anthropic::UnionOf[String, Airport]
  required :note, Anthropic::UnionOf[String, NilClass]
end
```